**The Skills extension and client capabilities**

The MCP Skills extension (`io.modelcontextprotocol/skills`) should be declared by a server whether or not a request's client capabilities name it. The same holds for answering `skills/list`, `skills/get`, and `resources/read`. Claude Code v2.1.332 or later does name the extension, on `skills/list` and `skills/get`. One more method gets called by Claude Code, `resources/list`, and the server can satisfy it with an empty list.